Sam, a QA engineer, sees a strip of buttons and a text box sitting over the Claude Code prompt. He wants custom keys for it and can't tell which block of `~/.claude/keybindings.json` should hold them.

That strip is the band above the prompt, a shared area where mods draw buttons, input fields and selects. Two of its actions, `abovePrompt:toggle` and `abovePrompt:focus`, apply in the `Chat` context, the main chat input area. The rest apply in the context of whatever has keyboard focus in the band or in a mod's pane: for example `AbovePrompt` for the band or one of its buttons, `AbovePromptInput` for an input field, and `AbovePromptSelect` for a select.

```json
{
  "bindings": [
    {
      "context": "Chat",
      "bindings": {
        "ctrl+y": "abovePrompt:focus"
      }
    },
    {
      "context": "AbovePrompt",
      "bindings": {
        "o": "abovePrompt:press"
      }
    }
  ]
}
```